**Selecting which groups of GitHub tools are enabled**

The GitHub connector bundled with Claude Desktop on 3P (third-party) comes with a default selection of github-mcp-server toolsets, and it uses them unless an administrator picks others. To enable a specific selection, the administrator writes the toolset names as a comma-separated list. That list belongs in the `toolsets` field of the GitHub entry in `managedMcpServers`.